**I'm already grouping cost by five dimensions. Can I still split it by kind of charge, or am I at the cap?**

You still can. The cost endpoint of the Usage and Cost Analytics API (beta), `GET /v1/organizations/analytics/cost`, has two extra dimensions that don't count toward the five-dimension limit on `group_by[]`:

- `group_by[]=cost_type` splits each row into one row for every cost type.
- `group_by[]=token_type` splits token cost into one row for every token type.

Both exist only on the cost endpoint, so `GET /v1/organizations/analytics/usage` doesn't offer them. The `limit` parameter, which sets page size, doesn't apply to these two dimensions either. A page can therefore hold more than `limit` rows, and code that treats `limit` as a maximum row count needs adjusting.